**In a lead/fetcher/writer setup, how could text from a webpage ever reach the writer?**

**Answer:** Through the lead. In this Claude Managed Agents (beta) design, which separates reading from acting inside one multiagent session, information moves like this:

- The lead reads your message and whatever the other two send back, and hands a task to each.
- The fetcher reads webpages and search results, then returns short results in the format its system prompt asks for.
- The writer reads its task from the lead and reports its result.

The fetcher's results are built from untrusted pages, and the lead can carry that text into the writer's task. For that reason, keep the permission policy on the writer's tools at `auto` or `always_ask`, the latter having a person approve each call.